An automatic tool loop needs an upper bound. In the Claude API's Go SDK, the beta `BetaToolRunner` executes Claude's tool calls and sends back the results without the caller stepping in, and a handler's denial is simply one more result, flagged `is_error: true`. The bound comes from a separate setting that should stay in place when approval gates are used: `MaxIterations`.